Three colleagues at a design agency bring Claude three Zoom ideas. Lena wants an assistant that works purely through tool calls. Omar wants tool calls plus ordinary API code. Grace's project revolves around Zoom Whiteboard. Each asks which guidance applies. The design-mcp-workflow skill in the partner-built Zoom plugin (anthropics/knowledge-work-plugins) gives Claude a routing rule for each case. MCP-only tasks, like Lena's, go to zoom-mcp. Hybrid tasks, which combine MCP tool calls with the REST API as Omar's does, go to both zoom-mcp and rest-api. If Whiteboard is central, as it is for Grace, the task goes to zoom-mcp/whiteboard. These are steps 2 through 4 of the skill's workflow, and they follow the opening decision on whether the problem is agentic tooling, deterministic automation, or both.